To keep payloads small, a QA automation developer planned to report only the browser tabs that changed after each step of her agent's run. That plan does not fit the `browser_state` block of the Claude API's beta Messages endpoint, the block a `tool_result` uses to describe the browser after a browser toolset member call. Its `tabs` array is the full inventory of all tabs open after the call, not a delta, so unchanged tabs are listed again every time. The array holds at most 100 entries. An empty array is allowed, but whenever there is at least one entry, exactly one of them must carry `active: true`. With three tabs open, she sends three entries and flags one; once all are closed, she sends the minimal form.

```json
{"type": "browser_state", "tabs": []}
```